**Starting a workspace on your own bucket**

Creating a workspace and linking a Google Cloud Storage bucket to it can be one Admin API call. The result is on Enterprise Frontier Safeguards, in beta, regardless of a Legacy Zero Data Retention arrangement at the organization level. Retry logic needs an exception for `workspace_created_incomplete`, which is returned when the workspace has already been made and must not prompt a resend. The call is Create Workspace, carrying the attach settings in `inference_data_privacy`. Java and PHP spell it `inferenceDataPrivacy`, while C# and Go spell it `InferenceDataPrivacy`.